The fsi-strip-profile skill in Anthropic's anthropics/financial-services repository requires five groups of metrics in a strip profile, an investment banking company profile. Financials cover revenue, EBITDA, margins (%), EPS and FCF (free cash flow) for ±3 years. Valuation covers market cap, EV (enterprise value), EV/Revenue, EV/EBITDA and P/E multiples. Growth means year-over-year rates. Ownership means the top 5 shareholders with their % ownership. Segments means product mix and/or geographic mix as a % breakdown.